**A project retention period that changes nothing for local sessions**

An admin shortens retention for projects and artifacts, yet the Compliance API keeps returning old Claude Code sessions from Claude Enterprise users' machines. That result is correct, because local sessions ignore periods scoped to projects or artifacts. To affect them, the organization needs a finite period scoped to chats or to all data. The setting is the custom conversation retention period, found in claude.ai by opening **Organization settings** and then **Data and privacy**.